The weekly digest of an astronomy newsletter summarizes research papers, and its developer has uploaded a PDF but can't tell which value identifies it in the next request: the filename or something else. With the Claude Files API, the upload response has an `id` field, and that value is what a Messages request takes as `file_id`.

In the Python SDK, with Claude model `claude-opus-5-6`:

```python
client = anthropic.Anthropic()
uploaded = client.files.upload(
    file=("document.pdf", open("/path/to/document.pdf", "rb"), "application/pdf"),
)
file_id = uploaded.id

response = client.messages.create(
    model="claude-opus-5-6",
    max_tokens=1024,
    messages=[
        {
            "role": "user",
            "content": [
                {"type": "text", "text": "Please summarize this document for me."},
                {"type": "document", "source": {"type": "file", "file_id": file_id}},
            ],
        }
    ],
)
print(response)
```

The `text` block holds the instruction and the `document` block points to the stored PDF. Later requests in the same workspace can reuse that ID without uploading the paper again.